**Q: How do I get a Zoom meeting's audio as bytes in C++ on Linux, and what format arrives?**

Subclass `IZoomSDKAudioRawDataDelegate`, a callback interface in the Zoom SDK, and override `onMixedAudioRawDataReceived(AudioRawData *data)`. Inside the callback, `data->GetBuffer()` gives the audio bytes and `data->GetBufferLen()` gives their length. According to the Raw Recording guide in the partner-built Zoom plugin from Anthropic's knowledge-work-plugins repository, the audio is 16-bit PCM, mono, at 16kHz or 32kHz. The guide's example appends each buffer to a file:

```cpp
class AudioRawDataDelegate : public IZoomSDKAudioRawDataDelegate {
public:
    void onMixedAudioRawDataReceived(AudioRawData *data) override {
        // Format: 16-bit PCM, 16kHz or 32kHz, mono
        std::ofstream file("meeting.pcm", std::ios::binary | std::ios::app);
        file.write(data->GetBuffer(), data->GetBufferLen());
    }
};
```